**Q: We'd like to clean up our architecture while we change languages. Does the rulebook template in the Claude Code Migration Kit allow for that?**

Not as written. Section 0 of the kit's `templates/RULEBOOK.md`, titled "Scope and posture," defines the job as a structure-preserving migration: the same architecture, the same data structures and the same file boundaries, unless a rule in the rulebook says otherwise. It tells agents, "You are translating, not improving."

A redesign needs two changes, which the template spells out in a comment. Replace section 0 with your own ARCHITECTURE.md, and delete the bakeoff from Step 2 of the kit's process. The kit's README also asks redesigning teams to read its "If you're redesigning" section first, because parts of the kit change and one part becomes invalid.